**Q: My Anthropic Terraform provider block has `platform = "bedrock"` and looks right, but the provider stops anyway. I run as my IAM user and have a Bedrock bearer token exported from other work. Could either be related?**

Both need fixing. For Claude Managed Agents on Amazon Bedrock, the `anthropics/anthropic` provider (beta) stops when the environment variable `AWS_BEARER_TOKEN_BEDROCK` is set, so clear it before running Terraform:

```bash
unset AWS_BEARER_TOKEN_BEDROCK
```

Your identity should change as well: on `platform = "bedrock"`, run Terraform as an IAM role, not an IAM user. While you're checking, confirm that the provider block sets `aws_region` and `aws_account_id` and leaves out `organization_id`.